A home energy app reads utility bills in PDF form, and its backlog has three tickets. Customers ask many follow-ups about a single bill. Thousands of old bills need importing. The meter reading has to be passed to a function that calculates savings.

Each ticket maps to a feature that works together with PDF support in the Claude API:

- **Follow-ups:** prompt caching improves performance when the same document is analyzed repeatedly. Add `"cache_control": {"type": "ephemeral"}` to the `document` block.
- **Bulk import:** batch processing handles documents at high volume. The Message Batches API processes many PDFs in one request, created in Python with `client.messages.batches.create`.
- **Meter reading:** tool use has Claude extract specific information from the bill and supply it as a tool input.